**Q: I'm new to Cowork. I've got the regulation as a PDF plus our product and policy docs on my laptop. How do I hand all that to Claude, and where does the result end up?**

Set a working folder. Put the regulation PDF, your product descriptions and your current policies in one folder on your machine. Then, in the Claude desktop app, choose **Add folder** and select it. A folder named `Regulatory/EU-AI-Act` might hold:

```
eu-ai-act-final-text.pdf
product-descriptions.docx
current-privacy-and-ai-policies.pdf
```

Claude Cowork reads from that folder and writes the applicability brief and the action table back to it. The brief is written against what you ship, and the action table is saved next to the regulation's text.